**I keep starting real Zoom meetings just to get a webhook to fire again. Is there a less tedious way to retest my handler?**

Yes: record the webhooks once and play them back. The testing and development guide in the Zoom plugin, a partner-built Claude plugin in Anthropic's knowledge-work-plugins GitHub repository, recommends building a simple webhook replay tool for this purpose. The tool has two halves. First, whenever Zoom sends an event to your endpoint, you write the payload to a file before processing it as usual. Later, when you want to test again, you read that file back, parse it, and pass it to the same handler that processes live events. The guide shows both halves in Node.js, using the `fs` module for saving and loading.